A task budget tells Claude how many tokens it has for an entire agentic loop, meaning all the work that follows one user message without tool results. The feature is in beta on Claude Platform and uses the header `task-budgets-2026-03-13`. Four kinds of tokens count against the allowance: thinking, tool calls, tool results and output. The budget is advisory: a supported model such as claude-opus-5-6 uses it to regulate its own spending during long agentic tasks.